Sofia, a product manager, asks Claude what was said in Tuesday's planning call. Claude can tell her about the meeting itself, but it can't get at the written record of the conversation.

The likely cause is a Microsoft default. With a work or school account, the Microsoft 365 connector lets Claude review Teams Calendar meeting information and read meeting transcripts, but by default Microsoft doesn't let apps access Teams meeting transcripts. A Teams administrator has to allow transcript access before Claude can read them, so Sofia's next step is to send that administrator Claude's note on transcript access:

https://support.claude.com/en/articles/12542951-set-up-the-microsoft-365-connector#h_0fe490eb1f

Teams Calendar is read-only in the connector. It has no write capability, even when the organization has turned on write actions, which let Claude make changes in other Microsoft 365 services.